Early 2027 is when Anthropic expects to make the first awards of the last credential in its Frontier Deployed Engineer Residency. To receive it, a resident finishes the program's 12-week residency and is then assessed on a final practical. It follows an earlier badge, Claude Resident Engineer, and it is named Claude Frontier Deployed Engineer.